Several internal services at Nadia's company post instructions to the same agent, each running under its own AWS role. When an odd request turns up in a thread, she wants to know which service sent it, and so far teams have been prefixing their messages with a name tag.

Events from Claude Managed Agents on Amazon Bedrock can carry that information. In Anthropic's example response for the beta List Session Thread Events endpoint, a `user.message` event includes a `sent_by` object that identifies the sender as an AWS IAM role:

```json
"sent_by": {
  "arn": "arn:aws:iam::111122223333:role/ExampleRole",
  "role_id": "AROAEXAMPLEID",
  "type": "role_actor"
}
```

The example's `type` is `role_actor`, the `arn` gives the role's ARN, and `role_id` holds the role's ID. Nadia calls `GET /anthropic/v1/sessions/{session_id}/threads/{thread_id}/events`, finds the message in `data`, and compares its `arn` with her list of service roles.